Elias built a Model Context Protocol (MCP) server with a currency-conversion tool. He returns the same protocol error whether a caller misspells the tool's name, sends a badly formed call, or passes a nonsense currency as an argument.

MCP 2026-07-28 treats these cases differently. `InvalidParamsError`, JSON-RPC code `-32602`, applies to tools in two cases. One is an unknown tool name:

```json
{ "code": -32602, "message": "Unknown tool: invalid_tool_name" }
```

The other is a request that does not satisfy the `CallToolRequest` schema:

```json
{ "code": -32602, "message": "Invalid params for tools/call: 'arguments' must be an object" }
```

Invalid tool arguments are the exception. They are reported as tool execution errors, with `isError` set to true. Elias keeps `-32602` for the misspelled name and the malformed call, and reports the nonsense currency as a tool execution error.